**Q: On an older Claude Code install, every model I choose fails with "There's an issue with the selected model." They can't all be gone, can they? I sign in with my claude.ai account.**

Check your version, because the cause may be your login. That message normally means the model name wasn't recognized or your account lacks access to it. Before v2.1.206, however, an expired claude.ai login that could no longer be refreshed made every model fail with this same error, so switching models didn't help.

On versions earlier than v2.1.206, sign in again from inside Claude Code:

```text
/login
```